Hannah administers her company's Claude Platform organization and tracks its API credentials in a spreadsheet that is always out of date. She would like a Python job that reads the real list, inspects individual entries and edits them.

The `client.organization.api_keys` resource in the Anthropic Python SDK has three methods for this. `list(**params)` calls GET /v1/organizations/api_keys and returns `SyncPage[APIKey]`. `retrieve(api_key_id)` calls GET /v1/organizations/api_keys/{api_key_id}, and `update(api_key_id, **params)` sends a POST to that same path. Both of those return an `APIKey`.

```python
# client is the SDK client; the params dicts hold request parameters
keys = client.organization.api_keys.list(**list_params)
key = client.organization.api_keys.retrieve(api_key_id)
key = client.organization.api_keys.update(api_key_id, **update_params)
```

One limit shapes her design: the SDK's method reference lists no create or delete method for organization API keys. Hannah keeps her job to listing, reading and updating.